**Research preview: the single status MCP tunnels hold**

Research preview is the status that MCP tunnels on Claude Platform carry on every model, from `claude-haiku-4-5-20251001` to `claude-opus-5-6`. An MCP tunnel links a workspace to private Model Context Protocol (MCP) servers, and no model offers that link at a more mature stage. Under this status the tunnels are provided as-is, without any uptime, support or continuity commitment. They also depend on Cloudflare, a third-party network provider that makes no availability commitment for the underlying transport.